**Repository limits for Claude Tag Bundles**

Repository limits in the Claude Tag API (beta, Claude Enterprise only) apply solely to updates that add an entry. Exceeding one returns `400` with `repository_limit_exceeded`.

| Limit | Value |
| --- | --- |
| Distinct entries in a list you add to | 1,000 |
| GitHub organizations and personal accounts where the Bundle holds access | 32 |
| Individually named write-access repositories per GitHub organization or personal account | 5,000 |
| Read-only repositories per GitHub organization or personal account | 5,000 |

`owner/*` counts once toward 1,000. The remaining three limits also count access that the lists leave out.